**Experienced with evals, new to latency work on the Claude API. What's the reference point for speed comparisons if production itself scores below our quality bar?**

You need a new one before chasing seconds. In a measured latency search, the baseline is normally your current setup, and it's included in every pass over the tasks. When that baseline fails the quality bar, the first job changes: find a configuration, meaning a combination of model, effort and thinking, that does clear the bar.

Once you have it, that configuration serves as the baseline for the rest of the search. Later candidates are compared with it, and the tie-break on fewer changes from the baseline counts from it as well.